# Worked example: retention with Unified Claude on in Claude Desktop on 3P

An administrator runs Claude Desktop on third-party (3P) 20.10192.0 with Unified Claude on and has set one retention key, `chatSessionRetentionDays`, to 90. Months later, old conversations that users started from the home screen are still on the devices.

**Diagnosis.** With Unified Claude on, a conversation started from the home screen is a task on every device that can run tasks. From Claude Desktop 20.3155.0, that includes devices that can't run Claude's virtual machine. From 20.10192.0, it also includes Windows devices with the legacy `.exe` install. The chat key covers Chat conversations, and while `taskSessionRetentionDays` is unset, neither key deletes a home-screen conversation that is a task.

**Fix.** The administrator keeps the chat key and adds the task key:

| Key | Value | Covers |
| - | - | - |
| `chatSessionRetentionDays` | 90 | Chat conversations |
| `taskSessionRetentionDays` | 90 | Home-screen conversations that are tasks, and users' other tasks |
| `codeSessionRetentionDays` | unset | Code sessions, which stay until the user deletes them |

Each key accepts 1 to 3650 days and covers one kind of session. With no key set, everything except incognito chats stays until the user deletes it. On a Claude apps gateway, or on a version before 19.28495.0, the task key goes by its earlier name, `coworkSessionRetentionDays`.

**A check on older devices.** A few laptops still run a version earlier than 6.28899.2. With the chat or task key set, their first start on 6.28899.2 or later can delete many idle chats and tasks that the old version kept past the period. Users get no notice and can't recover them. To keep some of those users' sessions, the administrator changes their configuration before the laptops update.